Undecided about a tricky refactor, Hana changes her Claude Code session from Sonnet 5 to Opus with `/model opus`, then to a third model, all before typing a prompt. Her team injects different instructions for each model, and she worries that Claude will receive contradictory notes.

It won't. The team's instructions come from `PostModelSwitch` hooks, handlers that run after the session's model changes in Claude Code v2.1.251 or later. Their output, either plain-text stdout on exit 0 or `additionalContext` in JSON, is delivered with the next request. When the model changes several times before that request, Claude Code delivers only the output for the last switch's target model. Hana's prompt therefore carries the note for the third model, and the Opus note is not sent. Hook authors shouldn't count on output from an intermediate switch reaching Claude.